**Q: Claude built our weekly digest and it looks great. Some of my team live in Slack and one director likes paper. How do I get it to everyone?**

A company digest that Claude creates as an artifact (the interactive HTML publication it produced for you) can go out in three ways. You can share the artifact link, keeping in mind that the people you invite need a Claude account. You can convert the digest to PDF for printing, which suits your director. You can also ask Claude to post a condensed version to Slack for the colleagues who read their news there, with a message such as "Post a condensed version of this digest to Slack."